The create-viz skill is part of the Data Analyst plugin in Anthropic's knowledge-work-plugins repository on GitHub, where it lives at `data/skills/create-viz/SKILL.md`. It creates publication-quality data visualizations using Python. Its description lists four situations in which to use it: turning query results or a DataFrame into a chart, selecting the right chart type for a trend or comparison, generating a plot for a report or presentation, and needing an interactive chart with hover and zoom.